Suppose a recruiter's agent is reading applicants' portfolio sites, and one site hides a command in a picture. The engineer who built the agent, Aisha, wants to know whether anything watches for such tricks while the task is running.

Anthropic's real-time classifiers fill that role. As described in the May 2026 article "Best practices for computer and browser use with Claude", they are probes that scan content entering Claude's context window and flag potential prompt injection attempts, which are adversarial instructions meant to hijack the agent.

The probes work across multiple modalities. They detect text hidden in page content, instructions embedded in images, and deceptive UI elements designed to trick the agent. When they identify an attack, they adjust Claude's behavior. Aisha gets them by default if she uses the official `computer_20251124` tool type through the API. Anthropic notes that they are one layer of defense, not a complete solution.